Of the ways to stop Claude from answering artifact comments on its own in Claude Code (v2.1.228 or later), one covers all artifacts and lasts until the session is over. Artifacts are web pages published from a session to claude.ai. Requesting that Claude resume has no effect afterward, and every background subagent that's running gets stopped by the same keys, so check what's in progress first. The trigger is pressing the chord `Ctrl+X Ctrl+K` two times inside a 3-second window.